**Q: My `/resume` list in Claude Code is cluttered with old experiments. Can I hide some of them and still get them back later?**

You can archive them if your session picker offers it. The session picker is the list of saved conversations that the Claude Code CLI opens when you run `/resume` inside a session or `claude --resume` with no arguments. Check the picker's keyboard hints: archiving is available only when `ctrl+e` appears there. If it does, highlight a session and press `Ctrl+E` to hide it from the list.

To bring one back, press `Ctrl+S` so that archived sessions show up, highlight the one you want, and press `Ctrl+E` again. Archiving only hides a session. Claude Code still deletes its transcript under the retention sweep rules.